**Decision guide: the MCP server works locally but fails as a claude.ai connector**

A server that responds to Claude Code, `curl` or MCP Inspector can still fail on claude.ai. The message that Claude displays tells you which of two explanations to pursue.

**If the message is "Couldn't reach the MCP server," look at DNS.** The Claude Code CLI and `curl` connect from your own machine, whereas claude.ai connects from Anthropic's servers. The two can receive different answers for one hostname. Ask these questions:

- Does the name resolve one way inside your network and another way outside it? This arrangement is called split-horizon DNS, and claude.ai may be receiving a private IP.
- Does the name come from a dynamic DNS provider? Such names often point at a home network behind NAT or carrier-grade NAT.
- Does it live in internal corporate DNS? A name that resolves on your VPN won't yield a routable address from the public internet.

**If the message is "Authorization with the MCP server failed," look for a redirect.** When the registered MCP URL answers with a `301`, `302`, `307` or `308` that points to a different host, Claude removes the `Authorization` header, as standard HTTP client security behavior requires. The new host sees a request with no credential and replies `401`.

This redirect is behind the common report "works in MCP Inspector or Claude Code CLI but not claude.ai." Those local clients fail fast on a redirect, so the bad URL is obvious at once. claude.ai goes along with the redirect and loses the credential, and the problem appears later as an authorization error. An OAuth flow that starts but doesn't complete gives the same message, so continue there if no redirect exists.